**Auditing inherited deployments on Microsoft Foundry with a short Python script**

A developer inherits a Microsoft Foundry resource with four Claude deployments that kept their default names, which match the model IDs. The first task is to confirm that each one answers. The resource has Microsoft Entra ID authentication enabled, so the script gives the Python SDK's `AnthropicFoundry` client a token provider from `azure.identity`.

```python
from anthropic import AnthropicFoundry
from azure.identity import DefaultAzureCredential, get_bearer_token_provider

token_provider = get_bearer_token_provider(
    DefaultAzureCredential(), "https://ai.azure.com/.default"
)
client = AnthropicFoundry(
    resource="example-resource",
    azure_ad_token_provider=token_provider,
)

for deployment in [
    "claude-opus-4-5",
    "claude-sonnet-4-6",
    "claude-fable-5-1",
    "claude-haiku-4-5",
]:
    message = client.messages.create(
        model=deployment,
        max_tokens=1024,
        messages=[{"role": "user", "content": "Hello!"}],
    )
    print(deployment, message.content)
```

The developer then notes what is known about each model.

| Model | Context window | Can be hosted on Azure |
| --- | --- | --- |
| Claude Opus 4.5 (deprecated) | 200k tokens | No |
| Claude Sonnet 4.6 | 1M tokens | No |
| Claude Fable 5.1 | 1M tokens | No |
| Claude Haiku 4.5 | 200k tokens | Yes |

Opus 4.5 and Haiku 4.5 are the only 200k-token models on Foundry, and all other available models offer 1M tokens. The first three rows must be hosted on Anthropic, a restriction they share with `claude-opus-4-7`, `claude-opus-4-6`, `claude-fable-5-2`, and `claude-fable-5`.

The deprecated row needs a date. Anthropic's Model deprecations page defines Deprecated and Retired, and its dates hold for Foundry. The developer also checks Deprecation history, which carries the date whenever Foundry has its own for a model.